Places where a company's filings disagreed with its credit agreement went unnoticed by Opus 5.5 but were found by another model, according to an unnamed customer's evaluation. The task was a credit committee review launched with a one-line prompt, and the model read every amendment to the loan, even one that had been filed solely as an exhibit. The customer, quoted on Anthropic's solutions page for AI agents, credits this result to Claude Opus 5.6.